Some organizations must name an eligibility list version when they mark a customer as eligible for zero data retention (ZDR), so sending `{"type": "policy"}` to the Claude API's `POST /v1/user_profiles/{id}` fails for them. The update also fails if the organization has no access to the list, if the `elst_` version ID was never published or has been retired, or if the request omits the `platform-efs-attestation-2026-11-05` beta header. All of these cases return status `400`.